How can an approval check tell that Claude is about to press "Book and pay"? A travel agency's developer, automating a desktop reservations program, hoped to read the button's label inside the check and interrupt only for payments.

The check in question is the `confirm` callable of the computer toolset, in beta in the Claude Python and TypeScript SDKs. It receives the tool and its input, and it never receives the screen. There is no special purchase or send action either. Paying for a ticket or sending a message reaches `confirm` as a plain `left_click`, `type`, or `key` call, like any other.

So the decision starts from the applications that Claude can reach on the desktop. Since this one can spend money through a click or a keystroke, the developer has `confirm` ask a person about clicks and keyboard input.